**Design note: one results script for two cloud platforms**

**Goal.** A single shell script downloads the `.jsonl` results of a Message Batch (a group of requests handled by the Message Batches API) from either Claude Platform on AWS or Google Cloud (Anthropic managed).

**Decision.** Keep one function per platform. The two requests share the tail of the path and the header `anthropic-version: 2026-10-21`, but they differ in host, credentials and workspace placement.

```bash
results_aws() {
  curl https://aws-external-anthropic.$AWS_REGION.api.aws/v1/messages/batches/$MESSAGE_BATCH_ID/results \
      -H 'anthropic-version: 2026-10-21' \
      --aws-sigv4 "aws:amz:$AWS_REGION:aws-external-anthropic" \
      --user "$AWS_ACCESS_KEY_ID:$AWS_SECRET_ACCESS_KEY" \
      -H "x-amz-security-token: $AWS_SESSION_TOKEN" \
      -H "anthropic-workspace-id: $ANTHROPIC_AWS_WORKSPACE_ID"
}

results_google() {
  curl https://claude.googleapis.com/v1/projects/$ANTHROPIC_GOOGLE_CLOUD_PROJECT/locations/global/workspaces/$ANTHROPIC_GOOGLE_CLOUD_WORKSPACE_ID/invoke/v1/messages/batches/$MESSAGE_BATCH_ID/results \
      -H 'anthropic-version: 2026-10-21' \
      -H "Authorization: Bearer $(gcloud auth application-default print-access-token)"
}
```

**Inputs.** The AWS function reads a region, an access key ID, a secret access key, a session token and a workspace ID. The Google Cloud function reads a project and a workspace ID, and it obtains its bearer token by running gcloud. Both read `MESSAGE_BATCH_ID`.

**Failure handling.** The Retrieve Message Batch results endpoint lists three error codes of its own, `claude_code_key_creator_not_member`, `cmek_key_disabled` and `organization_on_hold`, each with HTTP status 400. They appear in the response body at `error.details.error_code`, so on a failed call the script logs that field along with the status. A default branch covers the general HTTP errors that any Claude API method can return.

**Downstream.** Whichever function runs, the consumer joins each output line to its request on `custom_id`, since results may come out of request order.